Two members of a genomics lab want the same structured help in choosing their next project. The bench scientist works in Claude.ai, while the bioinformatician uses Claude Code, and they wonder whether one of them has to switch.

Neither does. The Scientific Problem Selection skill, a workflow that helps scientists choose high-impact problems, is available in both products, and only the installation differs. In Claude.ai, the scientific-problem-selection skill is downloaded as a ZIP file and uploaded: the bench scientist opens skills in Claude, selects Add, chooses the upload option, and selects the zip file. On Team and Enterprise plans, an Organization Owner can upload it for the organization. In Claude Code, the bioinformatician installs it with plugin commands:

```
/plugin marketplace add anthropics/life-sciences
/plugin install scientific-problem-selection@life-sciences
```